Azure permissions alone do not complete a Claude API federation setup, because part of the work happens in the Anthropic organization. There, someone has to register the Microsoft Entra tenant's issuer, create the account, and write the match against the token's claims. In Workload Identity Federation (WIF) these resources are called the federation issuer, the service account and the federation rule. Check first that you may create each of them in the Claude Console.